As new AI models and tools appear, a person may want collaboration skills that still apply after the change. Four connected competencies serve that purpose, improving the effectiveness, efficiency, ethics, and safety of human-AI collaboration whichever models or tools come along. They are Delegation, Description, Discernment, and Diligence, and as a group they form the AI Fluency Framework, taught on Claude Academy in "AI Fluency: Framework and foundations."